An analyst covering legal software wants hard numbers on whether lawyers use AI review tools at scale or merely try them once. Anthropic's customer case study on Spellbook, a company whose agents review contracts in Microsoft Word, gives two monthly figures. Spellbook's Claude-powered review agents run across about 530,000 contracts every month. On top of those reviews, the product handles more than 700,000 chat messages a month from practicing lawyers. Jordan Weir, Senior Engineer at Spellbook, put the second number in context: "Every single one of those is a lawyer," he noted, "a high-value professional whose time is worth a lot of money." The analyst can cite both figures as reported in Anthropic's case study.